# Comparing Confluence Cloud's three search endpoints

Confluence Cloud's v2 REST API cannot search. The API reference in the confluence plugin of Anthropic's claude-tag-plugins repository therefore sends all searching to v1, under `/rest/api/`, where three endpoints accept a query in Confluence Query Language (CQL).

| | `GET /rest/api/content/search` | `GET /rest/api/search` | `GET /rest/api/search/user` |
|---|---|---|---|
| Scope | Pages, blog posts, attachments, comments | Content, spaces and users | Users |
| Parameters | `cql` (required), `cqlcontext`, `expand`, `cursor`, `limit` | `cql`, `limit`, `start`, `includeArchivedSpaces`, `excerpt` | `cql`, `limit`, `start` |

On the content endpoint, `cqlcontext` is JSON of the shape `{"spaceKey","contentId","contentStatuses"}`, and further results come from following `_links.next`. The reference names these `expand` values as useful: `space`, `version`, `body.view`, `body.storage`, `history`, `metadata.labels`, `ancestors` and `children.page`.

The broader `/rest/api/search` endpoint returns typed results, so a hit appears under `.results[].content`, `.results[].space` or `.results[].user`. Its `excerpt` parameter accepts `highlight`, `indexed` or `none`. The user endpoint takes a query such as `user.fullname ~ "jane"`.

In that query, `~` is CQL's contains or fuzzy operator, and `!~` is its negated form. The remaining operators are `=`, `!=`, `>`, `>=`, `<`, `<=`, `IN` and `NOT IN`. Clauses are joined with `AND`, `OR`, `NOT` and parentheses, and `ORDER BY <field> [ASC|DESC]` sorts the results:

```
type = page AND title ~ "onboard*" ORDER BY lastmodified DESC
```